Serving a cached response, retrying on your own terms and simply passing a request along are all possible in middleware for the Anthropic PHP SDK. What separates them is how often the middleware continues down the chain and sends the request: zero times for a response of your own, several times for follow-up requests, once for forwarding. The closure that does this is `$next`, called up to twice here:

```php
use Psr\Http\Message\RequestInterface;
use Psr\Http\Message\ResponseInterface;

$retryOnce = function (RequestInterface $request, \Closure $next): ResponseInterface {
    $response = $next($request);
    return $response->getStatusCode() >= 500 ? $next($request) : $response;
};
```